**Three checks for a failed connection to the HTTP MCP server**

A wrong URL, an unreachable server and a token mismatch are the three things to rule out when a client fails to get through to the HTTP version of the TypeScript MCP server for Claude Managed Agents in the anthropics/claude-quickstarts repository. A mismatch means that the bearer token the client presents differs from the one the server holds. These checks apply when the response is HTTP 401 or when the connector displays "couldn't connect".